An oncologist has written that today's treatments for his patients "don't work well enough," and his co-investigator has asked for numbers and trial references in place of that phrase.

The clinical-trial-protocol skill in Anthropic's healthcare plugin asks Claude for that level of detail in Current Standard of Care, subsection B of the protocol's Background (Section 2.2), targeted at 50 lines. Claude describes the first-line treatments currently used, whether drugs, devices or procedures. It reports outcomes from pivotal trials, citing each by the NCT number (trial registry identifier) gathered in the skill's Step 1 research, along with response rates, survival data and symptom-improvement statistics.

The subsection then lists the limitations in four groups: efficacy limits expressed as the percentage of responders, safety and tolerability issues such as common adverse events, practical barriers such as cost and access, and unmet needs in subgroups.